A student finishing an accounting degree worries about what will be left of the job once software handles the repetitive parts. One vendor's view appears in Anthropic's case study of Campfire, a company that uses Claude to automate complex accounting tasks.

"Our ultimate goal is to elevate the accounting profession," said John Glasgow, Campfire's CEO and Founder. The method Campfire describes is automating the routine and repetitive aspects of accounting work. By doing so, it aims to transform accountants from number-crunchers to strategic advisors focused on driving business growth and making high-impact financial decisions. Campfire envisions automation eliminating tedious manual work and freeing accounting professionals to become strategic partners to their businesses. These statements are Campfire's aims and vision for the profession rather than measured results.